A backend developer named Tomasz has a long prompt he keeps retyping and wants to save it as a reusable file. He is unsure how to lay out such a file and where its label and summary belong.

The `talent-scan` command in the chief of staff agent example of Anthropic's `anthropics/claude-cookbooks` repository shows one layout. It is a Markdown file, `talent-scan.md`. It opens with front matter, a small block of fields set between two `---` lines. That block holds exactly two fields, a `name` and a one-line `description`, and the prompt body comes after the closing `---`. The top of the file reads:

```markdown
---
name: talent-scan
description: Scan the talent market for specific roles and provide hiring recommendations
---

Use the recruiter subagent to perform a talent market scan for: $ARGUMENTS
```

The rest of the body lists what to analyze and what to recommend.